**Will Claude know my tool is slow? I don't see a field for expected duration in the tool schema.**

For async tools on the Claude Messages API, where your app answers a slow call with `"status": "running"` and sends the result later, a slow tool is an ordinary custom tool: `name`, `description`, `input_schema`. To mention the duration, write it in the description. The one addition to `tools` is the wait tool, which Claude calls when it has nothing to do until a result arrives. In Python:

```python
tools = [
    {
        "name": "run_tests",
        "description": "Run the test suite of one package. A run takes minutes.",
        "input_schema": {"type": "object", "properties": {"package": {"type": "string"}}, "required": ["package"]},
    },
    {"type": "wait_20261101", "name": "wait", "max_wait_seconds": 600},
]
```

The API passes that 600-second limit on to Claude, but your own code has to apply it.